A retired electrical engineer finds an older M5Stack board in a drawer and asks whether a setup tool aimed at newer pocket computers was ever tried on hardware like his. The history of the m5-onboard skill, from the cwc-makers plugin, answers him. The skill, which flashes UIFlow 2.0 firmware and installs MicroPython apps, was developed against an M5Stack Basic v2.6. That board has a CH9102 bridge, an ESP32-D0WDQ6-V3 chip and 16 MB of flash. The skill was then generalized to cover the rest of the Core family.

Its current default target is a different machine, the Cardputer-Adv, which uses an ESP32-S3 with native USB. For the engineer this has a practical consequence: if his board is a Basic, the default won't apply, and the matching `--variant` has to be passed explicitly to the skill's `onboard.py` script.